**Lecture notes: reading a Claude model comparison column by column**

Today's example places the legacy Claude Sonnet 5.5 next to the four current models. Some columns separate the models and others do not.

*Context and max output.* These columns are uniform. Claude Fable 5.2, Claude Opus 5.6, Claude Sonnet 5.6, Claude Haiku 5.5, and Claude Sonnet 5.5 each offer a 1M-token context window and 128K tokens of output on the synchronous Messages API. To picture 1M tokens, use about 555k words or 2.5M Unicode characters on the current tokenizer, which arrived with Claude Opus 4.7. Models before it fit about 750k words in 1M tokens, and 200k tokens is roughly 150k words.

*Price and knowledge cutoff.* These columns vary.

| Model | Base input / output per million tokens | Reliable knowledge cutoff |
| :-- | :-- | :-- |
| Claude Fable 5.2 | $8 / $40 | June 2026 |
| Claude Opus 5.6 | $4 / $20 | October 2026 |
| Claude Sonnet 5.6 | $2 / $10 | October 2026 |
| Claude Sonnet 5.5 | $2 / $10 | June 2026 |
| Claude Haiku 5.5 | From $0.10 / $0.50 | June 2026 |

The reliable knowledge cutoff marks the date through which a model's knowledge is most extensive and reliable. Price does not predict it, since the most expensive and the least expensive models here share June 2026. For Claude Sonnet 5.5, the training data cutoff falls in the same month.

*Default effort.* This column gives the default of the effort parameter on the Claude API, and it also signals support. A model with no value there does not support the parameter. All five models above have a value.